**Is a version or beta header mandatory when I list a telemetry destination's workspaces?**

*Since this is a beta endpoint, I figured both headers are required. Am I right?*

Both are optional. The Claude API's List Telemetry Destination Workspaces endpoint, `GET /v1/organizations/telemetry_destinations/{destination_id}/workspaces`, is among the beta organization endpoints, and it accepts two optional headers. `anthropic-version` is a string. `anthropic-beta` is an array of AnthropicBeta values. A request can set the version and send no beta header, as this one does:

```bash
curl https://api.anthropic.com/v1/organizations/telemetry_destinations/$DESTINATION_ID/workspaces \
    -H 'anthropic-version: 2026-10-21' \
    -H "Authorization: Bearer $ANTHROPIC_API_KEY"
```

The `Authorization` header in that command is separate from those two and carries your API key.